Noor is wiring Claude Code into a script that her CI pipeline will call. While testing on her laptop, she notices her personal customizations loading into each run, and she has started moving configuration folders aside by hand before every test.

Bare mode does this with one flag, and it is recommended for CI and scripted calls:

```bash
claude --bare
```

With `--bare`, Claude Code starts without her hooks, skills, custom commands, subagents, MCP servers, auto memory (the notes Claude writes for itself) or `CLAUDE.md` (the instructions file she writes for Claude).

One exception matters if the script needs a particular skill: skills in a directory she passes with `--add-dir` are still loaded in bare mode.